**Gateway spend limits and sessions from another folder**

A Remote Control session may have run in a different folder on the computer you are using. For that case, Claude Code 2.1.359 (January 5, 2027) gave VS Code a button called "Open folder". People who want to see the spend limit set by a Claude apps gateway got it in the same version, inside the VS Code view named Account & usage.